Sam is wrapping up a trial of remote coding with Claude and wants Claude to stop holding his GitHub credentials. He still needs the GitHub command-line tool working on his laptop tomorrow morning.

He connected GitHub with `/web-setup` in the Claude Code CLI, which stored his `gh` token with his Claude account for cloud sessions. To remove it, he disconnects GitHub at claude.ai/customize/connectors. That deletes the GitHub credentials Claude Code cloud sessions use, whether they came from the browser or from `/web-setup`, and his cloud sessions have no GitHub access until he connects again.

His local `gh` stays signed in, as he wanted. The token itself is still valid on GitHub, though. Disconnecting only removes Anthropic's stored copy, and making the token unusable requires revoking it on GitHub.